A bicycle shop's chat widget has a watchdog that drops the connection after a few seconds without new text. It keeps killing healthy replies at the moment the assistant turns to a stronger model about frame sizing.

Silence at that point is normal for the advisor tool on the Claude Messages API (beta, header `advisor-tool-2026-03-01`). The advisor model's sub-inference does not stream, so the executor's stream pauses while it runs. A `server_tool_use` block with `name: "advisor"` announces the call, and the pause starts at that block's `content_block_stop` event.

During the gap, only standard SSE `ping` keepalives arrive, roughly every 30 seconds, and a short advisor call might show none. The watchdog therefore can't treat quiet after that block as failure or count on seeing a ping. The pause ends when the `advisor_tool_result` arrives in a single event.